A sales-email drafting tool gets a 400 error only on requests that Claude declines. Its requests set `speed: "fast"`, and its backup list names models and nothing else.

The tool uses client-side fallback, in which middleware in the Anthropic SDK retries a refused request on another model. An entry that leaves `speed` out retries at `"fast"`, and that returns a 400 error on a model with no fast mode. The middleware has one recovery step for such entries: if the retry gets a 429 or 529 error instead, it sends the request once more without `speed`. An entry that explicitly sets `"fast"` stays fast only.

The fix is a `null` speed on each entry, which removes `speed` from the retry. In Python:

```python
{"model": model, "speed": None}
```

The backup model then drafts the email at standard speed.